An online furniture store wants fresh descriptions for its whole catalog, written by Claude Opus 4.7. The developer estimates 10 million tokens going in and 2 million coming out, and nobody needs the results right away.

Claude Opus 4.7 costs $5 per million input tokens and $25 per million output tokens. At those base rates the job comes to $50 for input plus $50 for output, or $100. The Batch API takes 50% off both input and output, which works out to $2.50 and $12.50 per million tokens. Submitted as Batch API requests, the same catalog costs $25 plus $25, or $50 in total, so the developer should route this job through batches.